Because an update that changes a Claude Managed Agents agent produces a new version, a Go service may need to say which version a session runs. The string form of the session's `Agent` field, `OfString`, carries only an ID. Passing both an ID and a version number to `client.Beta.Sessions.New` calls for the typed variant `OfBetaManagedAgentsAgent`, which is named `OfBetaManagedAgentsAgents` in Go SDK 2.16.0 and earlier.

```go
pinned := anthropic.BetaSessionNewParamsAgentUnion{
    OfBetaManagedAgentsAgent: &anthropic.BetaManagedAgentsAgentParams{
        ID:      agent.ID,
        Version: anthropic.Int(agent.Version),
    },
}
// use as Agent: pinned in anthropic.BetaSessionNewParams
```